# How to review Claude's edits, from first diff to pull request

These steps apply to Claude Code Desktop, the **Code** tab of the Claude desktop app on macOS, Windows, and Linux (the Linux app is in beta).

1. **Point Claude at the right file.** Type `@filename` in the prompt box, using the name of the file you care about, to bring that file into the conversation. Results improve as Claude gets more context.

2. **Watch for the change indicator.** Once Claude has edited files, a marker such as `+12 -1` shows up. Click it to open the diff view, which displays the modifications.

3. **Go through the diff before you commit.** The diff view lets you move through the changes one file at a time.

4. **Comment where something is wrong.** Leave a comment on a specific line. Claude reads your comments and revises the code.

5. **Ask Claude for its own review.** Enter this command in the prompt box, and Claude reviews the changes itself:

```
/code-review
```

6. **Let Claude Code follow the pull request.** After the PR is open, Claude Code monitors the results of the CI (continuous integration) checks, and it can fix failures automatically.

Steps 3 and 4 are your review, step 5 is Claude's review, and step 6 covers the checks that run once a pull request exists.